A night-shift nurse has the wage statements from two hospitals sitting on her kitchen table. She would like to hand the paperwork over and receive a tax form she can look through, instead of a loose number scribbled on a notepad.

The Aiwyn Tax plugin, listed in the Claude marketplace and formerly known as Column Tax, works this way. The user gives Claude their tax documents, and W-2s are the example the listing names. What comes back is a 1040 in PDF format. The estimate of federal and state taxes is made with Aiwyn's tax engine. For the nurse, the steps are short: she adds Aiwyn Tax with the "Add to Claude" button on its listing, gives Claude her two W-2s, and gets the 1040 PDF in return.